Every Friday, Kwame pastes fifty Claude responses into a spreadsheet and scores them by hand to see whether his latest wording improved his tutoring app. The job eats an afternoon, and his scores drift with his mood. He wants the scoring done in a repeatable way on the AWS setup he already has.

The Claude Academy course "Claude with Amazon Bedrock" teaches building evaluation frameworks for prompts, and it uses two grading approaches: model-based grading, in which a model does the grading, and code-based grading, in which code does. Learning both gives Kwame two alternatives to his manual spreadsheet. Evaluation frameworks and systematic testing are among the focus areas of the 6-lesson "Prompt engineering" module. The course expects proficiency in Python and an AWS account with Bedrock access.